**Briefing: The Payroll Sheet in the month-end-prep Close Packet**

*When it appears.* The month-end-prep skill in Anthropic's small-business plugin produces a close packet whose xlsx workbook has three standard sheets: P&L, Reconciliation and Action Items. Payroll is a fourth sheet, and it is included only when a payroll connector is connected.

*What it shows.* The sheet sets payroll totals beside what the ledger recorded. It has one row per payroll run, a contractor row and a total row. The Run column holds the check date, or "Contractors" on the contractor-payments row.

*Where the numbers come from.* Gross pay is the payroll connector's `totals.gross_pay`. Employer taxes come from `totals.employer_taxes`, employee taxes from `totals.employee_taxes` and net pay from `totals.net_pay`. The contractor row differs, filling Net pay from `total.wages`.

*How it is checked.* The month's payroll expense lines from the ledger are matched by date. Delta is then the ledger amount minus the sum of net pay and employer taxes, and it is flagged when above 0.50. As an illustration, a ledger expense of 9,001.00 against net pay of 8,000.00 and employer taxes of 1,000.00 yields a Delta of 1.00, which is flagged.

*What stays off it.* The sheet carries totals only. Employee names and per-person amounts are left out, and the format reference gives its reason: the run count and the month totals are what an accountant needs.

*One footnote.* When Gusto supplied the contractor row, the sheet must note: "Contractor payments cover US contractors only."